**A model setting whose damage isn't undone by reverting it**

Consider an operator of a self-hosted Claude Managed Agents server who allows `system.message` events on a model without checking the inference provider. The provider turns out to refuse `system`-role messages on that model. Any session that already received such an event now fails on all of its later turns, and changing the setting back to `false` doesn't repair those sessions. Provider support therefore has to be confirmed before enabling the field, which is `system_message_supported` in the model's `models.settings` entry.